Pricing for usage billed to a linked customer comes from the customer's side. If Acme connects its Claude organization to an app, Acme's organization pays for that usage at Acme's own rates. The Admin or Billing member who approves for Acme reads this while going through Anthropic's approval page and clicks **Continue** afterward. The screen that carries the explanation is titled **How it works**, and the arrangement it describes is Linked billing, which the Claude API offers in beta.